**The launcher and inference credentials in Claude Desktop on 3P SSH sessions**

A launcher on an SSH host can start Claude Code for an SSH remote session in Claude Desktop on third-party (3P). Where it does, Claude Desktop passes no inference credential and refuses no credential kind. Claude Code uses whichever credential the launcher sets or the SSH account's own environment provides. On Google Cloud's Agent Platform, it can also use the account's application default credentials.